**Dating a Windows hook error message in Claude Code**

A log may show a blocked call with the text `blocking because Git Bash wasn't found and this hook doesn't set "shell" to "powershell", so only exit code 0 or 2 counts as its verdict.` This was Claude Code's error for a failed command hook on a Windows machine that had no Git Bash. The current message no longer mentions the `shell` field and ends with `counts as this hook's verdict.` The longer wording came from releases before v2.1.309.